Dashboards for a delivery-dispatch agent on Claude Sonnet 5.6 show its error-recovery branch firing on nearly every turn. The agent stamps the current time into its system prompt with each request, gets a 400, removes old reasoning and resends.

That branch treats a symptom of the Claude API's history-editing check, which rejects a `thinking` block as "bound to a different conversation" and covers every account on Claude Sonnet 5.6. Stripping thinking blocks, or sending `"drop_block"` under the beta `thinking-binding-controls-2026-08-01`, gets one request through. The cause remains, because the harness (the application code that assembles each request) keeps altering what came before.

The lasting fix is to change the harness so it stops editing history. After thinking blocks are produced, the system prompt, tool list and earlier messages stay as they were. Here the timestamp can move into the newest user message.